# Decision Guide: Which Claude Offering Fits a Government Organization?

Anthropic's government offerings can be narrowed down with four questions.

**1. Does the use require FedRAMP authorization?**
If it does not, Claude Enterprise is an option. Anthropic's Claude for government page describes Claude Enterprise as "Not FedRAMP authorized today" and intends it for government uses that don't require the authorization. If the use does require FedRAMP, set Claude Enterprise aside and continue to the next questions.

**2. Will the team work through the Claude API?**
For government use, the API is offered on AWS GovCloud and Google Cloud. The authorizations on those platforms run up to FedRAMP High.

**3. Does the organization want Claude Code or Claude Desktop through its own cloud?**
Both are available that way. The condition to check is the region, because FedRAMP High authorization follows the organization's region on this route.

**4. Is the organization eligible for Claude for Government?**
Claude for Government is delivered in a FedRAMP High authorized environment. Three kinds of organization can use it:

- U.S. federal, state, and local government agencies
- Qualifying public sector organizations
- Organizations that support government work, with government contractors as Anthropic's example

**Next action for Claude for Government.** An eligible organization sends a request through Anthropic's Contact Sales form and selects "Government & Public Sector" as its industry. The Claude for Government administrator guide has further information for those who want to learn more before or after making the request.